**Q: My MCP server uses OAuth. Which settings does the Anthropic Terraform provider give me for storing that login in a vault?**

Use the `auth.mcp_oauth` block of the `anthropic_beta_vault_credential` resource, which represents a credential stored in a vault. The block configures an OAuth credential for an MCP server and has five arguments, all marked optional: `access_token_wo` (the access token), `access_token_wo_version` (its version number), `expires_at` (the token's expiry), `mcp_server_url` (the server's URL) and `refresh` (refresh token settings). Setting a write-only argument such as `access_token_wo` needs Terraform 1.11 or later.

```terraform
auth = {
  mcp_oauth = {
    access_token_wo         = "example-access-token"
    access_token_wo_version = 1
    mcp_server_url          = "https://example-server.modelcontextprotocol.io/sse"
  }
}
```